**How low can a running session's cap go?**

The floor for a new cap is whatever the Claude Managed Agents (beta) session has already consumed. Take a session capped at `"2000"` ($20) that has used exactly $3 of list cost, its spend at public list rates. An update to `"400"` is valid although it lowers the cap, and so is one to `"3000"`. An update to `"300"` or `"250"` is not strictly greater than consumption, so it fails with status 400 and the text `budget.max_list_cost must be greater than the session's consumed list cost`.